Addepar said on Anthropic's Claude for Financial Advisors page that it has built the data and intelligence foundation investment professionals rely on to manage nearly $10 trillion in assets, with governance, rigor and controls built natively into its platform. The company stated that its collaboration with Anthropic brings its understanding of sophisticated investment portfolios into Claude, so that clients can reach Addepar's portfolio intelligence wherever they work.